A Python cleanup agent for a photo archive deleted a folder even though the operator had answered "no". The developer had used the tool runner in the Claude API's Python SDK, the beta helper that executes tool functions in a loop, and handled the refusal by supplying results directly:

```python
runner.append_messages(message, tool_results)
```

In Python this take-over does not stop the tool function, so the delete still ran. The approval gate belongs inside the function: it asks the operator first and returns a "user declined" result instead of deleting.

Leaving the loop with `break` is the other way to keep the function from running, but the call then stays pending. Call `runner.close()` before leaving:

```python
runner.close()
break
```

If approval is central to the product, a manual loop, where your own code runs the tools, is the recommended design.